**`BetaManagedAgentsMcpOAuthRefreshParams` (Java SDK, beta)**

`BetaManagedAgentsMcpOAuthRefreshParams` carries the refresh settings of an MCP OAuth credential in a Claude Managed Agents vault, the store for MCP server credentials. In the Anthropic Java SDK, the built object is passed to `.refresh(...)` on `BetaManagedAgentsMcpOAuthCreateParams` when the credential is created. The `scope` value is a single string, with spaces between the scopes.

```java
var refresh = BetaManagedAgentsMcpOAuthRefreshParams.builder()
    .tokenEndpoint("https://slack.com/api/oauth.v2.access")
    .clientId("1234567890.0987654321")
    .scope("channels:read chat:write")
    .refreshToken("xoxe-1-...")
    .clientSecretPostTokenEndpointAuth("abc123...")
    .build();
```